A developer at a retail company maintains a script that pulls Claude conversation records through the Compliance API. After a pilot group on the Enterprise plan joins the private beta of Claude Duet for Mac, she notices that none of their new conversations appear in the results. She spends a morning hunting for a bug and then considers filling the gap from Cowork monitoring.

Her script isn't the cause. Claude Duet chats aren't in the Compliance API yet, and that includes the screenshots and the text from files in those chats. Those screenshots can come from computer use, the beta feature in which Claude takes screenshots as it works in allowed apps and saves them with the conversation.

The fallback she has in mind isn't sound either. Admins shouldn't rely on Cowork monitoring for a record of Claude Duet chats.